**Which models support citations**

The Claude API's citations feature, which lets Claude cite the documents it answers from, is supported on all current Claude models. It is not tied to a single model. The Citations notebook in the Claude Cookbook picks `claude-sonnet-5-5` for its examples and sets it once during setup with the Anthropic Python SDK:

```python
import os
import anthropic

ANTHROPIC_API_KEY = os.environ.get("ANTHROPIC_API_KEY")
client = anthropic.Anthropic(api_key=ANTHROPIC_API_KEY)
MODEL = "claude-sonnet-5-5"
```